An infrastructure engineer for a property-management app runs the Terraform file from the Claude Console, and Google Cloud rejects part of it. She considers building the missing pieces by hand.

The file sets up customer-owned storage for Enterprise Frontier Safeguards (in beta), which holds a workspace's Sealed Safety Data in your own Cloud Storage bucket. The remedy is to fix the cause and run `terraform apply` again:

| Refusal | Step before applying again |
| --- | --- |
| In a new project, a grant or the bucket is refused | Wait 10 minutes |
| A grant to an Anthropic account or to Cloud Storage is refused | Allow the accounts |
| An organization policy refuses the key or the bucket | Check your other policies |

A few other failures, such as a tainted grant or a taken bucket name, have their own fixes. For a failure with no documented fix, apply again from the same folder with the same values.